A product researcher at a software company has heard that Anthropic runs interview-style research surveys, and she wants to take part. Her company gives her Claude for Work, and a colleague on the engineering team suggests that she could reach the survey through the company's Anthropic API access instead.

The tool she has in mind is Anthropic Interviewer, a research survey tool. Neither route will work for her, because Anthropic Interviewer is not currently available for Anthropic's commercial products, and Claude for Work and the Anthropic API are both examples of those. Anthropic Interviewer runs on Claude Free, Claude Pro and Claude Max. Her employer's commercial access is therefore the wrong place to look, while someone using Claude on the Free, Pro or Max plan is on a plan where the tool runs.